# From "the run failed" to the words that explain it

A span's status shows that a Claude API run failed, and its timing shows that a run was slow. Seeing why, reading the whole conversation, or turning real traces into evals takes the prompts and responses themselves. The default OpenTelemetry mode, Metadata only, leaves them out. Including them means that your observability platform keeps that text, and its access and retention settings then apply, which you should review against what your organization requires. The mode to select is Full content (`content` in the Anthropic SDK).